A sandboxed command in Claude Code may reach a host that the admin never listed in **Allowed egress hosts** in the Enterprise Admin Console. For a signed-in developer, hosts named in the computer's managed settings remain reachable, both those under `sandbox.network.allowedDomains` and those in `WebFetch(domain:…)` allow rules. To shut off one of them, the admin adds it in the console's JSON under `sandbox.network.deniedDomains`.